**Worked example: planning a dream for a coding assistant**

A developer runs a coding assistant on Claude Managed Agents and has 40 past sessions. She wants the assistant's memory to reflect the team's style preferences, so she plans a dream: an asynchronous job, in research preview on the Claude API, that produces a new memory store from an existing store and session transcripts. Forty sessions fall within the range of 1 to 100 that one dream accepts.

Her first question is whether the old transcripts still exist. They do, because she has not deleted them. Sessions are stateful resources, and their transcripts remain until deletion. Dreams are not eligible for zero data retention (ZDR), apart from self-hosted Managed Agents under Legacy ZDR.

Next she drafts `instructions`, the optional steering field, spelled `Instructions` in the C# and Go SDKs. It acts at every stage of the pipeline, so she writes guidance for each thing it can influence:

- For close reading, she names a focus area: coding-style preferences.
- For merging and dropping, she says to ignore one-off debugging notes and to preserve the entries on project setup unchanged.
- For structure, she states a convention for the whole output store: group the entries by programming language.

All three are high-level synthesis guidance, which is what the field is meant for.

She can experiment with this wording at no risk to the assistant's current memory. The dream writes its result to a separate output store and never alters the input. If her review finds the grouping unhelpful, she can discard that output.